**An old card I once used for Claude Pro isn't listed in my billing settings. That means Anthropic has no record of it, correct?**

That isn't a safe assumption. For Claude Pro, Max, and Ultra subscriptions purchased on the web, some cards you used in the past may be missing from the payment methods list in Settings > Billing yet remain stored with Anthropic's payment processor. To have one of those cards removed, contact the support team. Support is also the route if you need to remove the only card on your account, because the default payment method can't be removed until another card is made the default.